**`CLAUDE_CODE_GIT_BASH_PATH` is correct but still unused**

`CLAUDE_CODE_GIT_BASH_PATH` points Claude Code on Windows at a Git Bash executable. If the path is right, the file exists, and its name is an accepted one (`bash.exe`, `sh.exe`, `bash`, or `sh`), yet Claude Code still doesn't use it, endpoint security software may be interfering. Candidates include AppLocker, Group Policy software restriction policies, and EDR agents. Ask your IT team to allowlist `claude.exe` in the endpoint protection policy, along with the processes it spawns, including `cmd.exe` and `bash.exe`.